**How do I turn individual features on and off in the Zoom Video SDK UI Toolkit?**

Use the `featuresOptions` object inside the session config, where each feature has an `enable` flag. The Zoom plugin's pre-built video UI guide (Anthropic's knowledge-work-plugins repository) shows these keys: `preview`, which is the pre-join device check, plus `video`, `audio`, `share`, `chat`, `users`, `settings`, `virtualBackground`, `recording`, `caption` and `theme`. The guide notes that `recording` and `caption` require a paid plan, and its example leaves both disabled. An excerpt:

```javascript
const config = {
  // ... other config
  featuresOptions: {
    preview: { enable: true },        // Pre-join device check
    video: { enable: true },
    chat: { enable: true },
    recording: { enable: false },     // Requires paid plan
    caption: { enable: false }        // Requires paid plan
  }
};
```